**Building a read-only adoption report for Claude Enterprise, column by column**

An enablement lead wants a quarterly spreadsheet on how staff are taking up Claude. Every column can be filled by an Enterprise Admin API key that holds only read scopes, where a scope is one permission granted to the key.

The first columns cover usage. `read:analytics` opens two reporting APIs: the Claude Enterprise Analytics API for engagement, adoption, cost, and usage, and the Usage and Cost Analytics API for token usage and cost.

Training comes next. Claude Academy enrollments are available through the Admin API under `read:academy`. Whoever holds the key will see members' email addresses as part of that access.

The roster draws on Admin API user management, where member data and group data are scoped separately. Listing members and invites, and reading roles with their permissions, requires `read:members`. Listing groups and the people in them requires `read:rbac_groups`. The write counterparts, `write:members` and `write:rbac_groups`, stay off this key because the report changes nothing.

The last column lists project tags, which classify Claude Enterprise usage and cost. Their Admin API is in beta. `read:project_tags` shows the organization's tags, each tag's permitted list of values, and the tags set on every project. If the lead later wants to fix untagged projects, `write:project_tags` sets or removes tags and adds values to a list. Either scope acts across the whole organization, so private projects are included.

```text
read:analytics
read:academy
read:members
read:rbac_groups
read:project_tags
```